# Design Note: How the MCP Inspector v2 Docker Image Is Built

The Docker image for the MCP Inspector, the developer tool for Model Context Protocol servers, aims to be small and predictable. These are its main choices.

**Base and build.** The base is `node:22-slim`, pinned by digest. Dependency install scripts never run.

**Process management.** The Inspector starts stdio servers, which are MCP servers launched as processes, and they can leave other processes behind. `tini` runs as PID 1 to reap them.

**User and file ownership.** The Inspector runs as the non-root `node` user, which can write only to its home directory. The installed package remains owned by `root`. A stdio server runs as the same user as the Inspector that started it, so it can usually read anything the Inspector can read.

**Network binding.** To be reachable through Docker's `-p` flag, the Inspector has to bind `0.0.0.0` within the container. The backend normally refuses that, so the image sets `DANGEROUSLY_BIND_ALL_INTERFACES=true`. The opt-in reaches no further than the container's own interfaces; the way you publish the port determines which host interfaces see the Inspector.

**Health probes.** Container and orchestrator probes can call `GET /healthz` with no credentials. With the port published as `-p 127.0.0.1:6274:6274`:

```bash
curl http://127.0.0.1:6274/healthz
# {"status":"ok"}
```

The endpoint returns nothing beyond that body. It is one of the ungated paths, together with the page and its static assets. Token gating covers only `/api/*`, where each request must carry the per-launch token as `x-mcp-remote-auth: Bearer <token>`.